**In review: a status that invoiced apps skip**

**In review** is the status that the Claude Console's OAuth apps page shows while Anthropic reviews a Linked billing app or a change to it. Apps owned by an organization with invoiced billing, meaning one that Anthropic invoices for API usage, don't pass through it. With no review to wait for, such an app is live the moment it's published, and any eligible customer can link to it. Linked billing is in beta.